While testing on a disposable virtual machine, Marek tried to start Claude Code's overview of background sessions with permission checks bypassed. He added `--dangerously-skip-permissions`, saw no warning, and found that the flag had been ignored.

He was using agent view, the research-preview screen opened with `claude agents`, on a version older than v2.1.196. From v2.1.196, passing the flag to `claude agents` showed the bypass disclaimer instead of silently dropping the flag:

```bash
claude agents --dangerously-skip-permissions
```

After updating, Marek should expect that disclaimer. Two related additions came earlier, in Claude Code v2.1.143: `claude agents` began accepting the similarly named `--allow-dangerously-skip-permissions` flag, and the `worktree.bgIsolation` setting was added.